**Separate request class for streaming vs. normal calls?**

*Coming from libraries where the streaming request has its own type. In the Anthropic C# SDK, do I have to build two different objects if my app supports both modes?*

One type covers both. A Messages request is described by `MessageCreateParams`, which you bring in with `using Anthropic.Models.Messages;`, and both `client.Messages.Create` and `client.Messages.CreateStreaming` accept it:

```csharp
using Anthropic;
using Anthropic.Models.Messages;

AnthropicClient client = new();

MessageCreateParams parameters = new()
{
    MaxTokens = 1024,
    Messages = [new UserMessageParam { Content = "Hello, Claude" }],
    Model = Model.ClaudeOpus5_6,
};
```

`MaxTokens`, `Messages` and `Model` are set as properties in the initializer, and the user's turn is a `UserMessageParam` with its text in `Content`. Pass `parameters` to `Create` for a complete response, or to `CreateStreaming` for chunks.